Sound engineers at a concert-rental company want their gear-swap Slack channel free of Claude, and a developer proposes the most drastic route: delete the channel from the setup altogether so that Claude is gone for certain.

That route doesn't provide certainty. Once a channel is removed from Claude Tag (the API is in beta, for Claude Enterprise organizations only), it inherits whether Claude is on, so Claude can come back. Removal also irreversibly deletes the channel's settings, sessions, memory, and other Claude Tag data.

To simply turn Claude off, keep the resource in Anthropic's Terraform provider, set `enabled = false`, and run `terraform apply`:

```hcl
resource "anthropic_beta_claude_tag_slack_channel" "gear_swap" {
  slack = {
    workspace_id = "T01ABCD2EFG"
    channel_id   = "C0123456789"
  }

  settings = {
    enabled = false
    # keep the channel's other settings here
  }
}
```